**A draft that sounds like you and is easier to review**

Reviewing Claude's draft of a brand skill in Claude Cowork is more focused when you know which parts to check first, and the draft fits better when it follows your own structure and voice. To learn where to start checking, include the line "flag anything you're not confident about" in your request. To get the structure and voice, place an example you like in the folder that Claude reads your brand files from.